The host controls on `VideoClient` in the Zoom Video SDK for Web are six methods, each returning an `ExecutedResult`. `makeHost` makes a user host, `makeManager` makes a user manager, `revokeManager` removes a manager, and `removeUser` removes a user from the session. `changeName` changes the display name and takes an optional user ID. `reclaimHost` takes no arguments and works only for the original host.

```
makeHost(userId)
makeManager(userId)
revokeManager(userId)
removeUser(userId)
changeName(name, userId?)
reclaimHost()   // original host only
```